A clothing shop sells one jacket in four sizes, and its merchandiser wants to change the price and reorder stock. The developer setting up the merchant agent from Anthropic's repository anthropics/commerce-agents needs to know how such a product is represented and at which level those changes apply.

In the `merchant_agent` package this is a family listing. As defined in `types.py`, a family has `options` and `variants`, and the variants carry `option_values` and `variant_of`. A check in `gates.py` called the options hold means that a family listing is priced and restocked per variant, so the jacket's price and stock changes go to individual sizes. For the backend work, the repository's `docs/backends.md` covers listings with variants, as well as what to return for a figure the platform cannot supply.